A mobile developer reviews every change Claude Code makes, but the standard view of those changes doesn't suit her. She would prefer a version of her own, and a colleague on her team would rather switch it off entirely.

Both can get what they want. Anthropic says Claude Code's built-in `/diff` is now a mod, and users can turn it off or replace it. Mods are small TypeScript functions that hook into what Claude Code does, including drawing part of the screen, and run before, after, or instead of it. Her colleague can turn `/diff` off. She can replace it with a different mod, and one way to get one is to ask Claude Code to write it, after which Claude Code can install and hot reload it in her session. A replacement from someone else should come from a trusted source, because mods aren't sandboxed.